`VertexBackend.fromEnv()` configures the Anthropic Java SDK for Claude Models on Google Cloud (Google managed) from the environment. It reads two variables, `CLOUD_ML_REGION` and `ANTHROPIC_VERTEX_PROJECT_ID`, and it uses Application Default Credentials. The class comes from the `com.anthropic:anthropic-java-vertex` dependency, which is installed alongside the base `anthropic-java` artifact.

```java
AnthropicClient client = AnthropicOkHttpClient.builder()
    .backend(VertexBackend.fromEnv())
    .build();
```